Lena leads the mobile team at a fitness startup. Whenever she wants a repository added or a credential updated for Claude in `#mobile`, she messages the company's Owner and waits. Making her an Owner seems excessive for two channels.

Claude Tag has a narrower role for this: the channel manager, a member of the Claude organization named to set up specific channels without holding the Owner role.

Once `#mobile` is assigned to her, Lena can set its default model, add repositories, and manage credentials and plugins in the channel's own bundle, the set of tools and instructions belonging to that channel. One limit applies to code: she can add the repositories that her own GitHub account is an admin of. These abilities cover each channel assigned to her.